**I published a pull request dashboard from Claude Code, and my coworker sees different rows than I do on the same link. Is it broken?**

Probably not. When a published Claude Code artifact (a live web page on claude.ai) calls an MCP connector, the call uses the account of the person viewing the page by default, not the publisher's account. Your coworker's view comes from their own connected tools, so it reflects what their account can access.

Live sharing is the exception. If you turn it on for a dashboard, the calls you share run through your account, so check what data the dashboard shows before you share it.

Connector calls from artifacts require Claude Code v2.1.209 or later on a Pro, Max, Ultra, Team, or Enterprise plan.